**We version our reviewer agent carefully and registered it for workflows through the C# SDK. After a run, can we confirm which version did the work?**

Read the thread's `Agent` field (`agent` in JSON). In Claude Managed Agents (beta), when a workflow run uses an agent you listed in `PredefinedAgents` under `Workflows` in the `Multiagent` block, that thread's `Agent` shows the agent's `ID` and `Version`. The wire names are `predefined_agents`, `workflows`, and `multiagent`; Go uses the same spellings as C#, while Java and PHP call the list `predefinedAgents`. A thread of a subagent you listed shows the ID and version as well. Inline agents, which the workflow defines itself, have neither.